**Vanta and the Gap Between Detecting and Fixing a Compliance Failure**

Vanta is a cybersecurity company that runs a trust management platform. According to its Claude customer case study, more than 10,000 customers use the platform to automate compliance frameworks such as SOC 2 and ISO. The platform does this by running tests that verify whether a customer's security controls are in order.

A failed test identifies a problem but does not explain how to correct it. Iccha Sethi, VP of Engineering at Vanta, described the consequence: “Customers had failing tests and didn’t know how to fix them, compromising their security and compliance postures.” The work of correcting such a failure is called remediation, and Vanta decided to give customers clear remediation steps in addition to detecting issues.

Having staff write those steps was not a practical answer. Compliance frameworks contain thousands of controls spread across multiple cloud providers, and Vanta's team could not maintain handwritten instructions at that scale.

Vanta instead uses Claude, through the Claude Platform, to automate the instructions. Customers receive precise, code-based fixes for security issues that had previously required manual research and implementation. When a compliance test fails, the remediation system has Claude analyze the compliance issue, determine the customer's cloud environment, and produce a fix tailored to it. The output can be step-by-step instructions, code snippets, solution templates or commands for the AWS CLI, the command-line interface for AWS. The customer can apply the result immediately.